**Usage credits turned on mid-session need a restart**

Someone who enables usage credits while a Claude Code session is running should restart Claude Code, because the credits take effect after the restart. Claude Code began stating this directly on September 10, 2026, with version 2.1.268. The explanation was added to the message that reads "Usage credits required for 1M context".